**Recognizing the init message among Agent SDK messages**

An application built on `@anthropic-ai/claude-agent-sdk` for TypeScript iterates over the messages that `query()` yields. To find the one that describes the session's setup, such as its model, working directory and tools, look for a message whose `type` equals `"system"` and whose `subtype` equals `"init"`. That pair of values marks system initialization, and the TypeScript type for such a message is named `SDKSystemMessage`.

```typescript
type SDKSystemMessage = {
  type: "system";
  subtype: "init";
  // remaining fields omitted
};
```